A musician who maintains her band's website uses a Mac and a terminal whose colors don't always display well. After signing in to her coding assistant with a key, she also asks where on the machine that key is kept.

Claude Code 0.2.30 spoke to both points. Claude Code, Anthropic's agentic coding tool that lives in the terminal, gained an ANSI color theme in that release, added for better terminal compatibility. That theme was the option aimed at her display problem.

The second change concerned API keys. Starting with 0.2.30, they were stored in the macOS Keychain. The changelog marked this change as Mac-only, so it applied to her machine but not to a bandmate running Claude Code on another operating system.